A developer of a gardening-advice assistant wants to try lower `effort` on her Claude API calls. Her only quality check is reading a few answers by eye, which can't tell her whether advice has slipped.

What she lacks is an eval, a test set that scores output quality. In the `/claude-api cost-optimize` workflow, a tradeoff lever (one that exchanges cost for intelligence, such as effort or model choice) stays a proposal while it still needs an eval. The workflow includes a minimal eval recipe, and for something fuller it points to another subcommand:

```
/claude-api build-eval
```

The cost report names this command in its closing section on next steps and approvals when an eval is the prerequisite. With the eval built, she can measure the shortlisted levers one change at a time, keeping or reverting each.